**Settings allowed in `platformOverrides`**

`platformOverrides`, the per-operating-system object in a `managedMcpServers` entry of Claude Desktop on 3P, can repeat different settings depending on the entry type. A local (`stdio`) entry can repeat `command`, `args`, `env`, `envHelper` and `envHelperArgs`. A remote or web search entry can repeat `headersHelper` and `headersHelperArgs`. Set `headersHelper` in an override only if the entry sets it too. This fragment of a local entry uses example paths:

```json
"command": "C:\\Tools\\my-server.exe",
"platformOverrides": {
  "darwin": { "command": "/usr/local/bin/my-server" }
}
```